An associate has moved from litigation to an in-house role, and the answers she gave when she first set up the Legal Builder Hub plugin in Claude no longer describe her job. She wants to fix that one detail and leave everything else alone.

The plugin's customize skill offers guided customization of her Legal Builder Hub profile. Its purpose is to let a user change one thing without re-running the whole cold-start interview, the practice-profile interview that recommends and installs a starter pack of community legal skills. Among the items it can adjust are the practice profile, the installed starter pack, and the watched registries where the hub looks for skills. For her move, she uses customize to change the practice profile only.